**Passing the CORS preflight test (Claude for M365 connectors)**

The CORS preflight test for an MCP connector used by the Claude Office add-ins on a third-party platform is this command:

```bash
curl -si -X OPTIONS https://mcp.example.com/mcp -H "Origin: https://pivot.claude.ai" -H "Access-Control-Request-Method: POST" -H "Access-Control-Request-Headers: content-type,mcp-protocol-version"
```

A passing response meets three conditions together. Its status is 2xx, `Access-Control-Allow-Origin` is `https://pivot.claude.ai` or `*`, and `Access-Control-Allow-Headers` covers each header name the command sent. Only the preflight gets checked this way. The server must still put CORS headers on its responses to `POST` requests.